A Claude Code skill can be started in two ways, according to the skills reference of the claude-automation-recommender skill in the claude-code-setup plugin. Claude can invoke the skill automatically when it is relevant, or a user can call it directly by typing a slash followed by the skill's name:

```
/skill-name
```

Some skills come pre-built in official plugins, and those plugins are installed with the `/plugin install` command.